A rejected Claude API request that contains a computer use or browser use toolset entry may be failing because of a conflicting beta header. The remedy is to drop the header and request fine-grained tool streaming (tool input sent without buffering) per tool, through `eager_input_streaming` on the relevant user-defined tools. The header that the API refuses alongside either toolset entry is `fine-grained-tool-streaming-2025-05-14`.